Aisha runs a small open-source project whose contributors talk in Discord. When a message arrives that concerns her code, she copies it into her Claude Code terminal by hand, which means nothing happens while she is out of the house.

The Claude Code feature that fits is Channels. Channels forward Telegram, Discord, or iMessage into a session, so that Claude reacts to messages while she is away. With Discord forwarded into her session, the messages reach Claude without her pasting them.

Remote Control is a different Claude Code feature: it connects claude.ai/code or the Claude mobile app to a session on her machine, so that she can continue the conversation herself from a phone or browser. Because Aisha wants Claude to react to chat messages in her absence, Channels is the match.